A backend engineer at a logistics firm wants one complete, working example before he builds an agent that both discards stale shipping-log reads and summarizes its own history.

The Claude API handles the first job with tool-result clearing, which removes old tool output but keeps the record of the call. It handles the second with compaction, which distills the conversation into a summary. The Claude Cookbook (March 20, 2026) combines them in Python like this:

```python
betas = ["context-management-2025-06-27", "compact-2026-01-12"]
context_management = {
    "edits": [
        {
            "type": "clear_tool_uses_20250919",
            "trigger": {"type": "input_tokens", "value": 200_000},
            "keep": {"type": "tool_uses", "value": 6},
            "clear_at_least": {"type": "input_tokens", "value": 30_000},
            "exclude_tools": ["memory"],
        },
        {
            "type": "compact_20260112",
            "trigger": {"type": "input_tokens", "value": 180_000},
        },
    ],
}
```

He can copy the shape, but he should choose his own numbers. These values were tuned for demo visibility and are not a production recommendation; suitable thresholds depend on how his agent's context grows.